**Which checks tell me the balance sheet and cash tie out in a model built with the 3-statement-model skill?**

Three checks in the formula reference of the 3-statement-model skill (model-builder plugin, anthropics/financial-services) cover this, and each has to come out to zero:

```
BS Balance Check:       = Assets - Liabilities - Equity  (must = 0)
Cash Tie-Out:           = BS Cash - CF Ending Cash       (must = 0)
Cash Monthly vs Annual: = Closing Cash (Monthly) - Closing Cash (Annual)  (must = 0)
```

The BS Balance Check confirms that assets equal liabilities plus equity. The Cash Tie-Out compares Cash on the balance sheet (BS) with Ending Cash on the cash flow statement (CF). Cash Monthly vs Annual compares closing cash in the monthly view with closing cash in the annual view.